# Two Routes to One Result in the Managed Agents SDKs

Claude Managed Agents (beta) sometimes lets a developer express a choice in more than one way. Knowing whether the routes are equivalent, or whether one is narrower, prevents needless rewrites and missing settings.

## The worker: equivalent routes

Self-hosted environments use a worker class called `EnvironmentWorker`. One route is a direct import. In Python:

```python
from anthropic.lib.environments import EnvironmentWorker
```

TypeScript finds the class in `@anthropic-ai/sdk/helpers/beta/environments`, and Go in `anthropic-sdk-go/v2/lib/environments`. The other route goes through the client: `client.beta.environments.work.worker(...)` is a factory whose return value is that same class. It is a neighbor of `environments.work.poller`, `environments.work.stats` and `environments.work.stop`.

## The effort level: equivalent spellings

Inside an agent's `model` object, `effort` names one of `low`, `medium`, `high`, `xhigh` or `max`. These two values request the same level:

```python
{"id": "claude-opus-5-6", "effort": "medium"}
{"id": "claude-opus-5-6", "effort": {"type": "medium"}}
```

## The model: one route is narrower

On agent create, `model` accepts a string or an object, and here the two differ in reach. Writing `model="claude-opus-5-6"` selects the model at `standard` speed and says nothing more. Only the object, which moves the name into `id`, can carry `speed`, `effort` or `inference_geo`. An agent that starts with the string form has to switch to the object once any of those three settings is wanted.